An on-call engineer for an IT helpdesk bot on Claude Fable 5.1 finds `prefix_binding_mismatch` with `pattern=tool_schema_changed` in the logs. She diffs every tool's `input_schema` against yesterday's version, finds them identical, and is stuck.

She should diff the descriptions too. The finding comes from the Claude API's preserved-thinking prefix check, which verifies that the conversation before a replayed `thinking` block is unchanged and compares each tool's name, description and `input_schema`. The API reports a description edit and a schema edit with the same word, `tool_schema_changed`, so the pattern name alone doesn't tell which part moved.

In her case a teammate had reworded the password-reset tool's description mid-conversation, invalidating all thinking produced before that edit. Freezing each tool's text for the life of the conversation prevents both kinds of edit.